**I thought the Anthropic SDK was a thin wrapper that sends whatever I pass. Does it check anything about how long a request will take?**

It does. For non-streaming calls to the Messages API of the Claude API, meaning calls that return the whole message in a single response, the Anthropic SDK validates that the request is not expected to go beyond a 10-minute timeout.

So plan differently for work that you expect to run longer than that. Consider the streaming Messages API or the Message Batches API, and avoid a large `max_tokens` value unless you use one of them. If you want streaming but only care about the finished message, the SDK can consume the stream for you. In Python, open `client.messages.stream(...)` and call `get_final_message()` on the stream.